Gwen is a technical writer who rewrites confusing guides and sorts incoming issues for the Model Context Protocol (MCP) project. She rarely writes code and has started learning a programming language, mostly because she believes that only programmers get a formal role.

Under the MCP Contributor Ladder, which sets the requirements for the project's roles, she doesn't need that detour. Seven kinds of work count equally toward every role: code, specification text, documentation, triage, security work, community work and moderation. Her documentation and triage carry the same weight as an engineer's code.

The Member role asks for several contributions, including at least one merged pull request or accepted contribution, with ongoing engagement over 2-3 months. Further up, a documentation area is one of the named areas that a Maintainer can own.